**Q: A teammate told me Zoom has classic OAuth scopes for clinical notes, but that the Zoom plugin's reference doesn't say which APIs they go with. Is that accurate?**

Your teammate is right on both points. The classic scopes reference in the Zoom plugin for Claude (anthropics/knowledge-work-plugins repository) includes a category named Integration Healthcare, which holds two scopes:

- `clinical_note:read:admin`, described as "Read Clinical Notes"
- `clinical_note:update:admin`, described as "Update Clinical Notes"

Scopes in categories such as Docs, Group and Mail are each followed by an "Associated APIs" list naming the calls they cover. These two entries have no such list, so the reference gives only their names and short descriptions.